**Case study: one job per agent in the Nakama fleet**

Shahboz Ibragimov, a business development representative on Anthropic's Japan team, split his workflow across several agents on Claude Managed Agents and gave each a single clear job. His reasoning, set out in October 2026, was that one responsibility makes an agent easy to reason about and easy to track, most of all when something is off. The fleet is the Nakama ("the crew," or more literally the companions you work with). Its five scheduled agents are Furiwake, Sabaki, Henji, Shoudan and Nokori, named in Japanese because that is the language they mostly work in, and a coordinator is the sixth.

Furiwake, whose name means "sorting," shows how narrow a job can be. It is the first agent to run, and it routes leads. It reads the daily inbound queue, weighs the number of leads and the priority of each, checks which reps are in that day, and assigns each lead to the right one, so no lead lacks an owner when the team starts. Its work can be checked afterward, because every run finishes with a report to a dedicated Slack channel covering every lead in and every lead assigned. Qualifying Ibragimov's leads and drafting emails belong to other agents.

Maintenance of the fleet is also a job of its own. The coordinator serves as operations manager: between runs it updates the agents' instructions and the shared knowledge base. Roughly every 15 minutes it looks in the Nakama's Slack channel for a change request written in plain language and carries it out. Requests to alter instructions and system prompts can come only from Ibragimov.